**`clear_tool_uses_20250919` and its default trigger**

`clear_tool_uses_20250919` is the tool-clearing edit of context editing, a beta feature of the Claude API (beta flag `context-management-2025-06-27`). Its trigger defaults to 100K tokens, so an agent loop that peaks far below that size never fires it, and the edit changes no request. The claims-adjudication loop in the Claude Cookbook's cost optimization notebook (August 9, 2026) is such a case, peaking at about 15K tokens. With default settings, the edit is passed like this in Python:

```python
context_management={"edits": [{"type": "clear_tool_uses_20250919"}]}
```